# Which address goes where on self-hosted Claude Managed Agents

Running Claude Managed Agents on your own server involves several addresses and hosts, and each one is set in a different place.

**From a client to the server.** The SDK and the `ant` CLI take the server's address from `ANTHROPIC_BASE_URL` and the server API key from `ANTHROPIC_API_KEY`. An SDK or CLI example copied from a hosted Managed Agents guide therefore calls your server when you run it in the terminal that has both variables. The cURL examples in those guides spell out `https://api.anthropic.com`. Substitute `$ANTHROPIC_BASE_URL` before running one.

**From your own workers to the server.** Workers run the agent's built-in tools. The admin command `cma-server-admin bootstrap`, which creates an environment and its key, takes a `-base-url` value: the address where those workers reach the server.

| Workers run on | `-base-url` |
| --- | --- |
| The machine with the quickstart stack | `http://127.0.0.1:8400` |
| Another machine | The `https` address of the TLS proxy in front of the server |

The value is also the address that the admin CLI itself calls, so the machine where you run it must be able to reach that address.

**To MCP servers.** Connecting an MCP server, with its token stored in a vault, requires that server's host on the allowlist for MCP servers. OAuth credentials require a further entry, the token endpoint's host.

**To Git hosts.** Work in a Git repository requires the Git host to be allowed in the server's settings. The example agent in the hosted GitHub guide needs that permission and one more: `api.githubcopilot.com` on the allowlist for MCP servers.